**MacOS-MCP's pre-built toolset**

MacOS-MCP, an MCP server that bridges AI agents with macOS, comes with what its Claude marketplace listing calls a "Rich Toolset for Desktop Automation". The tools are pre-built, and the listing groups what they cover into application control, mouse and keyboard input, scrolling, shell commands and desktop state capture.